**Q: Can I make our developers use API keys when they log in to Claude Code with a Console account?**

Yes. Claude Code lets Claude Console users sign in without creating an API key, and you can disable that for the whole organization. Open your Claude Console organization's Security page and turn off **Allow signing in to apps without an API key**. Only someone with the Admin role in that Console organization can change the setting. After it's off, developers who log in to Claude Code with Console have to take the route that creates an API key. Before you switch it off, confirm that **Allow creating new API keys** is on and that each developer has a role that can create keys.